A web developer has finished a file-upload feature on an older application. She wants to know whether her new work introduces a vulnerability, without wading through every old problem in the project.

The Scan changes job of the Claude Security plugin for Claude Code is a security review of the diff. It reports only flaws that the change takes part in and leaves the rest to a scan of the codebase, so a flaw unrelated to her branch will not appear in this report.

Effort is the setting for how much work a scan does. For a feature-sized change like hers, the plugin's README advises choosing `high`. She can request both the job and the effort in one line:

```
/claude-security scan my branch at high
```